Impersonation threats against a Claude Enterprise MCP tunnel survive its TLS session. An attacker can run a proxy that Anthropic trusts and read your requests, OAuth tokens included, with any of three credential sets. A connect token plus a setup token lets them add their own certificate authority (CA). A connect token plus a private key works whether the key belongs to your CA or your server certificate. An Owner's account needs nothing more: an Owner or Primary Owner can create both tokens, so their claude.ai session alone is enough.